A voice kiosk at a train station reads the assistant's answer aloud by taking the first item of each reply. On some requests the speaker now stays silent, because that first item turns out to be a list of tools.

The kiosk uses the MCP connector (beta), which lets the Claude Messages API call tools on remote Model Context Protocol servers. Under the `mcp-client-2026-09-15` or `mcp-client-2026-11-21` beta header, a response starts with an `mcp_tool_listing` block for each server that the API asked for its tools. Position zero therefore holds different things on different requests, and `content[0]` is unreliable.

Select blocks by their `type` field. With the Python SDK, where `response` is the result of `client.beta.messages.create`:

```python
text_blocks = [block for block in response.content if block.type == "text"]
results = [block for block in response.content if block.type == "mcp_tool_result"]
```

This works whether or not listing blocks are present.